# Choosing a model and thinking setting for a fast order-lookup assistant

A retailer wants quick replies from a Claude API assistant that calls an order-lookup tool and returns JSON. Three questions settle the configuration.

**1. Can the candidate model turn thinking off?** These model IDs can:

- Opus: `claude-opus-5`, `claude-opus-4-8`, `claude-opus-4-7`, `claude-opus-4-6`, `claude-opus-4-5-20251101`
- Sonnet: `claude-sonnet-5-5`, `claude-sonnet-5`, `claude-sonnet-4-6`
- Haiku: `claude-haiku-5-5`, `claude-haiku-4-5-20251001`

The feature is eligible for zero data retention (ZDR), with restrictions for Covered Models. Claude Sonnet 5.6 is absent from the list because its thinking is always on, which can add cost and latency. A team moving to it starts at `low` effort. For any always-thinking model, the way to get less thinking is to drop the `thinking` parameter and reduce `output_config.effort`; if none is acceptable, pick a model from the list.

**2. Which type does it take?** Claude Haiku 5.5 and Claude Opus 5 use `disabled`, while Claude Sonnet 5.5 uses `between_tools`. All three need effort at `high` or lower. Hosting doesn't alter this: the feature is stable, with the same rule, on Microsoft Foundry, Claude Models on Google Cloud (Anthropic managed and Google managed), Claude Platform on AWS, Amazon Bedrock, Amazon Bedrock (bedrock-runtime) and the Claude API.

**3. Does the workload suit thinking off?** This one doesn't. The assistant combines JSON output with the retailer's own tool, and Claude Haiku 5.5 with thinking off can skip a call that it needs. Requests of this kind should use adaptive thinking:

```json
{
  "model": "claude-haiku-5-5",
  "thinking": {"type": "adaptive"}
}
```